# Claude Code Settings Outside the Terminal: Questions and Answers

**Why doesn't `/config` open in the VS Code chat panel?**
The `/config` command is part of Claude Code's terminal interface. The VS Code chat panel doesn't open it, and neither does the desktop app. From either one, edit a settings file or use that app's own settings.

**My project has no settings file yet. If I create one while a session is running, will Claude Code load it?**
Yes for a project file: Claude Code loads a file in the project's `.claude/` folder even if you made the folder during the current session. For other locations, a settings file created mid-session loads when its folder was already present at session start.

**Does anything run when I edit a settings file by hand?**
Claude Code runs the `ConfigChange` hook for direct edits to settings files. The exception is managed settings, meaning those your organization deploys, when they come from MDM or the claude.ai console. The hook doesn't run for those deliveries.

**Where can I read Claude Code's system prompt so that I can adjust it?**
It isn't published. If the aim is to have Claude follow standing instructions, write them in `CLAUDE.md` files or pass them with the `--append-system-prompt` flag.